Before relying on token-spend control in Microsoft Foundry, check the hosting, because the model lists are not the same. Hosted on Azure, the control covers Claude Haiku 5.5, three Sonnet models (Claude Sonnet 5.6, Claude Sonnet 5.5, Claude Sonnet 5) and three Opus models (Claude Opus 5.5, Claude Opus 5, Claude Opus 4.8), through the Messages API only. Claude Opus 5.6, for example, is listed when Foundry is hosted on Anthropic but not when it is hosted on Azure. The control is effort, set as `output_config.effort` on the request.